**BrowseComp in the Claude Cookbook agentic search harness**

BrowseComp is an agentic search benchmark whose questions have a single answer, in the style of "Which 1995 film…". DeepSearchQA questions are set-valued and are scored with an F1 grader over a list of expected items. When the Claude Cookbook's Python harness for the Messages API moves from DeepSearchQA to BrowseComp, the grader is the only part of the harness that changes. The tools, the betas and `sample()`, the function that runs the agent loop for one question, stay as they are.

```python
from utils.agentic_search import grade_browsecomp
```